Rosa wrote her own orchestration for an event-planning app and gave each helper agent a timer at the moment it was created. Every helper therefore began at zero, however long the customer had already waited.

The Claude Cookbook's multi-agent latency notebook (Python, default model `claude-fable-5-1`) passes one team clock to the lead and to every helper instead. Its smoke test output, published September 18, 2026, recorded these clock lines:

```
lead     [elapsed 0s] -> [elapsed 4s] -> [elapsed 5s] -> [elapsed 6s]
helper1  [elapsed 4s]
helper2  [elapsed 4s]
helper3  [elapsed 4s]
helper4  [elapsed 4s]
```

The lead started at `[elapsed 0s]` and spawned all four helpers at 4s. Each helper's first line read `[elapsed 4s]`, which confirmed that helpers saw the team's elapsed time rather than a clock of their own. Rosa can start one clock with the task and look for the same pattern in her logs.